Two `append` calls for one session can overlap in a Claude Agent SDK `SessionStore`, and if the adapter maintains a summary sidecar they can race on it. A per-session lock, a compare-and-swap, or a transaction prevents this by making the read, the fold, and the write run as a serialized unit. The protection belongs around the whole sequence because the middle step, the `foldSessionSummary` helper (`fold_session_summary` in the Python SDK), is itself pure.